**Q: I'm new to the Claude API and have a pile of prompts to run. Is there a way to hand them over together, and which endpoint would I call?**

Yes. The beta Message Batches API in the Claude API accepts a group of Message creation requests together, and that group is called a Message Batch. You create one with a POST to the batches path:

```
POST /v1/messages/batches
```

This call sends the batch of Message creation requests. Pay attention to the HTTP method, because the same path serves two purposes. A POST to `/v1/messages/batches` creates a batch, while a GET to `/v1/messages/batches` lists the Message Batches that already exist within a Workspace.